# How to let Claude read and post in Teams through the local Microsoft 365 connector

An administrator controls the Teams abilities of Claude Desktop's local Microsoft 365 connector through the `scope` field of the connector's `managedMcpServers` entry. The connector requests exactly the scopes listed there, plus `User.Read` and `offline_access`, so keep standard scopes such as `Chat.Read` in the list.

1. **Add the read scopes that the tools need.** `teams_list_chats` lists the user's chats and their members, which is how Claude finds a chat to read or post in. `chat_message_search` covers 1:1 chats, group chats, and channels, and needs `ChannelMessage.Read.All` on top of `Chat.Read`. `teams_list_teams` and `teams_list_channels` need `Team.ReadBasic.All` and `Channel.ReadBasic.All`. `teams_list_channel_messages` needs `ChannelMessage.Read.All` to list a channel's messages or one conversation's replies. Grant admin consent for `ChannelMessage.Read.All` before listing it, or Microsoft Entra refuses the whole token request (`AADSTS65001`).
2. **Add `People.Read` for name lookups.** It enables `search_people`, which finds people by name or email address, with contact details.
3. **Pick the write scopes.** Read scopes alone leave the connector read-only. `ChatMessage.Send` posts in existing chats, `ChannelMessage.Send` posts and replies in channels, and `Chat.Create` starts 1:1 and group chats. A write tool appears only when its scope is listed, so adding just `ChatMessage.Send` exposes posting in existing chats and no other Teams action.
4. **Consent on the app registration.** Every listed scope must also be consented there.
5. **Check the result.** `get_granted_scopes` shows the scopes that Microsoft Entra grants the connector for the signed-in user, and `get_me` returns that user's own profile.

Taking the write scopes out of the list again returns the connector to read-only.